**Q: `gcloud services enable` says it can't find `anthropic-managed-claude.cloudpartnerservices.goog`. Spelling is right. What now?**

Check which account is running the command. During setup of Claude Models on Google Cloud (Anthropic managed), the fix for this problem is to run it as the account that completed the purchase in Google Cloud Marketplace. If a teammate made the purchase, have it run under that teammate's account:

```bash
gcloud services enable claude.googleapis.com \
  anthropic-managed-claude.cloudpartnerservices.goog \
  --project=my-project-id
```

Use your own project ID in place of `my-project-id`. The other route is to contact your Anthropic account representative.